An entry in `fallbacks` can carry its own effort or thinking setting in server-side fallback, the Claude API beta that retries refused requests on another model. Set the field on the entry when a fallback answer ignored the setting you expected. The API returns no error for a value that the fallback model doesn't support; the setting simply falls to that model's default.